A help desk technician receives two tickets from laptops running old installs of Claude Desktop connected to Claude for Government. Both screenshots show a **Configuration sync issue** banner, and he is about to start rechecking the device profiles.

The app version is the thing to check. On Claude Desktop versions earlier than 1.34493.0, an ended Claude for Government session can appear as this banner. Versions earlier than 1.32352.0 that ask for the **Apply settings from your organization?** approval also show the banner, together with this text:

```
bootstrap response is missing required field(s): inferenceGatewayBaseUrl
```

The technician starts both fixes the same way, by updating Claude Desktop to the latest version. After the update, a user whose session ended signs in again, and a user who is asked to apply the organization's settings answers that prompt.